Parallel tool use can be tested with the Claude API Python SDK by sending a request that needs several independent calls and counting the `tool_use` blocks. Here `tools` holds definitions for `get_weather` and `get_time`, and `ANTHROPIC_API_KEY` is set in the environment. A count above one means the response contains parallel calls.

```python
client = Anthropic()
messages = [
    {
        "role": "user",
        "content": "What's the weather in SF and NYC, and what time is it there?",
    }
]
response = client.messages.create(
    model="claude-opus-5-6", max_tokens=1024, messages=messages, tools=tools
)
tool_uses = [block for block in response.content if block.type == "tool_use"]
print(len(tool_uses) > 1)
```